Ahmed has a rough prototype on his laptop that lets Claude query his museum's ticketing API. Colleagues at the front desk keep asking when they can try it. He is unsure whether it behaves correctly and has no idea how to make it available beyond his own machine.

The Claude Academy course on building an MCP server, at academy.claude.com/courses/build-an-mcp-server, covers the gaps he has. MCP is the Model Context Protocol, an open-source standard, and an MCP server connects Claude to an API. Someone who finishes the course knows three things: how to write MCP tools, how to test them, and how to host the MCP server so that other people can use it. For Ahmed, the testing material addresses his doubts about correctness, and the hosting material addresses getting the server to his colleagues.